`date` is an optional query parameter of the Claude API endpoint `GET /v1/organizations/analytics/connectors` (Get Connector Usage, for Claude Enterprise plans, with a `read:analytics` API key). It selects the day whose connector usage is returned. The value is a UTC date written as YYYY-MM-DD and cannot be earlier than 2026-01-01. A request uses either `date` or `starting_date`, the parameter that begins a date range, and never both.

```
GET /v1/organizations/analytics/connectors?date=2026-03-15
```